**Annotated script: what identity does SWA give a Python token provider?**

A Python service can authenticate to the Claude API with a token provider, a function that fetches a JWT-SVID (a short-lived token holding a SPIFFE ID) from the Idira Secure Workload Access (SWA) Agent for Workload Identity Federation. This setup keeps the token in memory, so reading its claims means fetching one. The script uses the third-party py-spiffe library on a VM:

```bash
export SPIFFE_ENDPOINT_SOCKET="unix:///run/swa-agent/api.sock"
python3 - <<'PY'
import base64, json
from spiffe import JwtSource

with JwtSource() as source:
    svid = source.fetch_svid(audience={"https://api.anthropic.com"})
payload = svid.token.split(".")[1]
claims = json.loads(base64.urlsafe_b64decode(payload + "=" * (-len(payload) % 4)))
print("sub:", claims["sub"])
PY
```

- **The export** points the library at the SWA Agent socket.
- **`fetch_svid`** takes the audience as a set. SWA issues nothing if the script runs in a host shell or debug container that the node group's policy doesn't match, so run it as the workload's user.
- **`payload` and `claims`** take the token's second segment, pad it, and decode it into JSON.
- **`sub`** should be the SPIFFE ID that the federation rule matches.

The output is useful with a custom SPIFFE ID template: write the rule with the ID the template should yield, then compare it with the printed `sub`. If exchanges fail with `match_subject_prefix` and `sub` is your workload's ID or its spiffe-helper's, adjust `subject_prefix` to match.

Other setups need other methods. With spiffe-helper, decode the file at `ANTHROPIC_IDENTITY_TOKEN_FILE` using `jq`. Where Python isn't available, a test call puts the claims on the Claude Console's **Authentication events** tab.